**How a tool definition can make an MCP host fetch URLs**

A hostile Model Context Protocol (MCP) tool definition can steer the host into requesting an internal metadata endpoint, or into downloading a payload big enough to drain its resources. The attack works against naive schema processors that issue an HTTP request for each reference they meet, and it amounts to server-side request forgery (SSRF) and fetch amplification. The opening is the `$ref` keyword, which may hold an absolute URI under JSON Schema 2020-12. SEP-2106 (created 2026-01-06, Final) flags this danger and prohibits automatic network dereferencing.